**Q: The revised vendor agreement is in. Can Claude Tag tell me whether it fixes what we flagged before? I figured saying "compare with last time" would be enough.**

It can make that comparison, but name the timeframe. Claude Tag looks back by listing the Slack channel's earlier sessions and reading them, so saying when the earlier review happened matters. A message like this one does it:

```text
@Claude review the updated vendor agreement against the checklist, then compare with what the review in this channel found last month and post what changed.
```

Post it in the channel where the earlier review took place, since those are the sessions Claude reads. The updated agreement and the checklist come from the channel's connected tool.